**How did the Claude Cookbook RAG example grade its final answers? Was it exact string matching?**

No, a second model did the grading. In the recorded run of the Claude Cookbook guide "Retrieval augmented generation" (RAG), published July 2, 2024, Claude 3 Haiku generated the answers and Claude 3.5 Sonnet acted as the judge. For each question in the end-to-end evaluation, the judge compared the Generated Answer with a reference called the Correct Answer. Its reasoning went in `<explanation>` tags, followed by a true or false verdict in `<is_correct>` tags. A shortened reply looked like this:

```xml
<content>
<explanation>The Generated Answer is correct. ...</explanation>
<is_correct>true</is_correct>
</content>
```

Expect different absolute scores if you re-run the evaluation on current models.